Hana administers a shared Linux server with no keychain and plans to protect the MCP Inspector's credentials file with a memorable password saved next to it. Both halves of that plan need changing. The Inspector's file secret store is encrypted only when a key is supplied, and the key should be generated rather than chosen:

```bash
(umask 077 && openssl rand -base64 32 > ~/.config/mcp-inspector/secret-key)
export MCP_INSPECTOR_SECRET_KEY_FILE=~/.config/mcp-inspector/secret-key
```

With a key in place, the MCP Inspector encrypts the file with AES-256-GCM. It stretches the passphrase with scrypt against a random salt that is regenerated on every write. Hana should keep the key away from the secrets file, from that file's backups and from any repository. Until she opts in with a key, the file remains plaintext.